Some things in a Claude Enterprise organization can be done only by the Primary Owner, and they remain excluded when a custom role is given an Owner's admin permissions. That exclusion is a stated limit of the beta setting Anthropic announced on October 20, 2026, under the name Owner access: it matches an Owner's admin permissions and stops short of Primary Owner-only actions.